**Q: Something went wrong inside one of my Daytona sandboxes from the claude-quickstarts demo. What is running in there, and where do I find its log?**

The process inside each sandbox is `sandbox_runner.py`, and its own log is `/tmp/runner.log` inside the Daytona sandbox.

The runner's job is short. It decodes the sessions token, a credential scoped to that one session, from `ANTHROPIC_WORK_SECRET`. It builds the client with that token and then calls `handle_item()`.

The file is an identical copy of the runner in the `modal/` demo, a sibling directory under `managed-agents/self-hosted-sandboxes/` in anthropics/claude-quickstarts. The README of the `modal/` demo explains what the runner does and how to customize its tools.